The atomic operation pattern, from the marketplace-considerations reference in the plugin-dev plugin's command-development skill (anthropics/claude-plugins-official), has a Claude Code slash command either fully succeed or fully fail. Changes are made in a temporary directory first. An exit status `$?` of 0 leads to moving them into `./target/`; any other status leads to deleting the directory, which leaves nothing applied and makes a retry safe.

```markdown
Creating temporary workspace...
TEMP_DIR=$(mktemp -d)

Performing changes in isolated environment...
[Make changes in $TEMP_DIR]

if [ $? -eq 0 ]; then
  ✓ Changes validated

  Applying changes atomically...
  mv $TEMP_DIR/* ./target/

  ✓ Operation complete
else
  ❌ Changes failed validation

  Rolling back...
  rm -rf $TEMP_DIR

  No changes applied. Safe to retry.
fi
```